A thread can be shut down while its workflow run is still going in Claude Managed Agents (beta), where a run executes a program the agent wrote. This can happen after the thread has returned its result or the run has finished with it, and it happens by the end of the run at the latest. Should the thread be running or waiting on your client, the server stops it beforehand. The step is archiving. The server performs it without action from you, and the thread stays listed with status `terminated`.